**Q: After I drop my custom template into the chat, how does the clinical-trial-protocol skill from anthropics/healthcare keep track of it?**

The Clinical Trial Initialization Skill gives Claude three instructions for a user-supplied protocol template. Claude notes the file path or name in the conversation. It stores a reference to the file in the `user_provided_template` field of the intervention metadata, which is written to `waypoints/intervention_metadata.json` in Step 4. It also confirms receipt to the user with this message, filling in the file's name:

```
✓ Custom template received: [filename]. This will be used in protocol generation.
```

In the metadata, `user_provided_template` contains `provided`, `file_path`, `file_name` and `notes`.